A crowdsourced weather app collects one-line reports such as "hail on Main Street" from a user base that doubles every quarter. The team wants every report screened by Claude and has to choose a model that the budget can carry as traffic climbs.

The size of the data is an important factor in that choice. When cost is a concern, a smaller model such as Claude Haiku 5.5 is an excellent option because of its cost-effectiveness. Anthropic's estimate for a social media platform receiving 1 billion posts per month shows the gap:

| Model | Estimated monthly cost |
|---|---|
| Claude Haiku 5.5 | $3,610 USD |
| Claude Opus 5 | $180,500 USD |
| Claude Opus 4.8 | $180,500 USD |

The estimate assumes 100-character posts and a 3% flag rate, and actual costs might differ. The weather team starts with Claude Haiku 5.5 and evaluates its accuracy on their own reports.